**What `<REDACTED>` means in a Cowork model response event**

If the literal string `<REDACTED>` shows up where a reply should be in Cowork's OpenTelemetry data, model response capture is disabled. With capture enabled, the same field contains the model's text output, cut off at 60 KB and without any thinking content. The field is the `response` attribute of the `assistant_response` event. That event is part of monitoring for Team and Enterprise plans and is logged by Claude desktop app 1.17377 and later versions.